**Finding out how much context a Claude Code plugin takes**

An author who wants to know what a plugin puts into Claude's context first needs Claude Code to load it. Installing it or keeping it in a skills directory satisfies that, and so does pointing to its folder with `--plugin-dir` on the same command line. The tool for the measurement is `claude plugin details <plugin-name>`, run from the shell rather than inside a Claude Code session. For a plugin named `formatter` in a local folder:

```bash
claude --plugin-dir ./formatter plugin details formatter
```

When `formatter` is already installed, `claude plugin details formatter` is enough.